**`/diff` in Claude Code**

`/diff` is a Claude Code command that opens an interactive viewer of your uncommitted changes. It presents them as a diff, which is the before-and-after of a change: the lines removed and the lines added, file by file. The viewer can also show what each of Claude's turns changed.

```
/diff
```

Run it to read the actual edits before you rely on Claude's summary of them.